**Q: I assume the Frontend Design plugin has Claude jump straight into writing code and style it afterward. Correct?**

No, the order is the reverse. The Frontend Design plugin in the Claude marketplace establishes a design framework before coding, according to its listing. That framework comes from identifying three things: the purpose of the interface, the audience it serves, and a specific aesthetic direction. For the aesthetic direction, the listing gives brutalist, maximalist, retro-futuristic, luxury and playful as examples, and it ends that list with "etc.", so those five are illustrations and not the full set. The code is written after purpose, audience and direction have been identified.